**Four folders start with `review-` in our customer's EFS bucket. I assumed Anthropic's review role has full read/write on all of them. Right?**

Its access varies by prefix. The review role in the Amazon S3 Terraform setup file for Claude Platform's Enterprise Frontier Safeguards (EFS) gets:

- `review-cases/*`: write, read and list.
- `review-responses/*`: read and list, with no write.
- `review-summaries/*` and `review-notices/*`: creation of new objects only. Writes must carry `If-None-Match`, and `s3:GetObject` isn't granted there, so the role can't read those files back.

Each of these statements also carries `StringNotEquals = { "aws:SourceIdentity" = "anthropic-efs-review-removal" }`. The source identity is the purpose label set when the role is assumed, so a session opened for removal gets none of these read, write or list rights.